**The Zoom plugin's RTMS note on credential modes**

The RTMS environment-variable reference in the partner-built Zoom plugin for Claude (anthropics/knowledge-work-plugins) ends with a note on credentials: "Choose one credential mode per deployment: OAuth or Video SDK credentials." Following this advice, a Zoom RTMS deployment uses either OAuth credentials, such as `ZOOM_CLIENT_ID` and `ZOOM_CLIENT_SECRET`, or Video SDK credentials, `ZOOM_VIDEO_SDK_KEY` and `ZOOM_VIDEO_SDK_SECRET`, and not both at once.